**The `model` query parameter**

`model` is an optional query parameter of the Claude API endpoint `GET /v1/organizations/rate_limits`. Supplying it reduces the result to the single rate-limit entry that contains the named model. Both full model names and aliases are accepted. Be ready for a 404 response, which is returned when the model is not found and also when the model has no rate limits for your organization.